To read who requested a directory connector in a Claude Enterprise organization, the calling key needs one of three scopes. With an Admin API key, either `read:connectors` or `read:org_audit` is sufficient. With a Compliance Access Key, the scope is `read:compliance_org_data`, and it is accepted only as long as the Compliance API is enabled. These are the credential rules for List Connector Request Requesters in the Claude API's Connectors API, which is in beta and not offered to Claude Platform (Claude Console) organizations or organizations with HIPAA readiness enabled.